**Q: When is it worth adding sample inputs to a Claude API tool, and can the samples be rough?**

Samples pay off for tools with complex inputs, nested objects or format-sensitive parameters. They go in the optional `input_examples` field, an array of example input objects that show Claude how to use the tool. Rough samples won't do: the examples are schema-validated, so each one must be valid against the tool's `input_schema`. For a `get_weather` tool with a required `location` string and an optional `unit` limited to `celsius` or `fahrenheit`, the field could look like this:

```json
"input_examples": [
  {"location": "San Francisco, CA", "unit": "fahrenheit"},
  {"location": "San Francisco, CA"}
]
```

Treat examples as a supplement. A clear `description` remains the priority, so write that first.